Priya builds an internal code-review bot on the Claude Agent SDK and wants her application to impose a few rules on every session it starts, such as switching off hooks. On her own machine the rules apply, but on company laptops they seem to vanish.

Keys that an application passes in the Agent SDK's `managedSettings` option are parent settings, meaning settings supplied by the process that launches Claude Code. On a machine where an administrator deploys managed settings, Claude Code can ignore parent settings unless the administrator lets an embedding host add policy, through the `parentSettingsBehavior: "merge"` opt-in. Priya needs her administrator to allow it.

She also needs to check versions. Passing `disableAllHooks`, `allowedHttpHookUrls`, `httpHookAllowedEnvVars` or `disableSkillShellExecution` in `managedSettings` requires Claude Code v2.1.309 or later, or TypeScript Agent SDK v0.3.309 or later.